**An onboarding conversation about browser use and data**

A new engineer joined a team whose agent uses Claude's browser use tool, which lets Claude navigate and act on webpages. She had questions for the tech lead.

**Engineer:** Whose browser does Claude drive?

**Lead:** Ours. The tool is client-side, so our code executes each click and page load. Anthropic doesn't run browser actions, and it doesn't retain page content beyond standard API handling.

**Engineer:** Is that the same as zero data retention?

**Lead:** It's the detail given under the zero data retention status, usually shortened to ZDR. The tool is eligible for ZDR, but restrictions apply to Covered Models, so always quote the status with that condition attached.

**Engineer:** Then I assume it's HIPAA eligible as well.

**Lead:** No, those are two separate statuses with opposite answers. ZDR is eligible with restrictions. HIPAA is not eligible, and the tool isn't covered under HIPAA readiness.

**Engineer:** Would the API refuse a request because of that?

**Lead:** It wouldn't. Requests that include browser use are not blocked, so no rejection arrives to point out that coverage is missing.

**Engineer:** Last one. Our config says Claude Sonnet 5.5. Why that model?

**Lead:** We ship on Amazon Bedrock (bedrock-runtime), Claude Platform on AWS, and Microsoft Foundry (hosted on Azure), and only seven models support browser use on all of them. Claude Sonnet 5.5 is one. The other six are Claude Sonnet 5.6, Claude Sonnet 5, Claude Opus 5.5, Claude Opus 5, Claude Opus 4.8, and Claude Haiku 5.5.